Halfway through a finance bot, Marcus is stuck. His code fetched a price after Claude asked for it, but he can't see where the number goes next or how to tie it to the request for it.

In the Claude Messages API, a call to a client tool (one that the developer runs) arrives as a `tool_use` content block. Asked "What's the S&P 500 at today?", the model might produce:

```json
{
  "type": "tool_use",
  "id": "toolu_01D7FLrfh4GYq7yT1ULFeyMV",
  "name": "get_stock_price",
  "input": { "ticker": "^GSPC" }
}
```

Marcus runs `get_stock_price` with `{"ticker": "^GSPC"}` and puts the answer in a subsequent `user` message as a `tool_result` block:

```json
{
  "type": "tool_result",
  "tool_use_id": "toolu_01D7FLrfh4GYq7yT1ULFeyMV",
  "content": "259.75 USD"
}
```

The link between the two is the identifier: `tool_use_id` repeats the `id` of the `tool_use` block, and `content` holds what his tool returned.